**Q: Our teams use Java, C# and PHP. How does each one construct the Managed Agents config entry for the URL-fetching tool?**

All three SDKs build the `web_fetch` override for `agent_toolset_20260401` (the prebuilt Claude Managed Agents toolset) from the per-tool type `BetaManagedAgentsWebFetchToolConfigParams`, because in these languages `configs` is a union with one type per tool. Only the syntax differs.

Java uses a builder passed to `addConfig`, where `...` marks your settings:

```java
.addConfig(BetaManagedAgentsWebFetchToolConfigParams.builder()...build())
```

C# uses an object initializer:

```csharp
new BetaManagedAgentsWebFetchToolConfigParams { Enabled = false }
```

PHP calls the static `with` method using a named argument:

```php
BetaManagedAgentsWebFetchToolConfigParams::with(enabled: false)
```

The C# and PHP examples produce an entry that disables `web_fetch`.